Signups had doubled since a Claude-generated documentation feature shipped, according to a Code with Claude session description. That feature takes a connected GitHub repo or a pasted URL and returns a fully branded documentation site, and it runs on a multi-agent architecture. The claim of doubled signups appears in the listing for the session "Designing multi-agent systems: when to split, when to sandbox, what to ship".